A food delivery startup posts a chat message whenever its nightly menu-sync agent is triggered. On each notification, the developer's handler pages through the job's entire history to find the newest entry, which gets slower as the months pass.

Claude Managed Agents (beta) offers a direct lookup. The job is a scheduled deployment, which starts sessions on a cron schedule, and each attempt is stored as a deployment run. A `deployment_run` webhook event carries the run ID as its `data.id`. The handler reads that value and retrieves the single run:

```
GET /v1/deployment_runs/{deployment_run_id}
```

For an event whose `data.id` is `drun_01abc124`, the request is `GET /v1/deployment_runs/drun_01abc124`. The run then tells the handler what to post: a successful run contains the `session_id` of the session it started, and a failed one includes an `error` with a `type` and a `message`.